An attachment's `kind` decides how the full report viewer displays it in the claude-api skill's eval hill-climbing workflow for Claude apps. Kinds `image` and `svg` render inline. Kind `html` renders in a sandboxed scrollable iframe, and `pdf` opens in the browser's native viewer. Kinds `json` and `text` appear in a `<pre>` element. Each of these has a Hide/Show toggle. Anything else, meaning kind `file` such as a docx or pptx, shows as a download chip. This entry gets the iframe:

```json
{"kind":"html","ref":"v2/out/case_3.html"}
```